AWS credentials authenticate the curl example that deletes a Managed Agents session on Claude Platform on AWS through the beta Delete Session endpoint. The access key ID and secret access key are joined by a colon in `--user`, the session token goes in the `x-amz-security-token` header, and a signing string names the region and `aws-external-anthropic`. These three lines carry the authentication:

```bash
--aws-sigv4 "aws:amz:$AWS_REGION:aws-external-anthropic" \
--user "$AWS_ACCESS_KEY_ID:$AWS_SECRET_ACCESS_KEY" \
-H "x-amz-security-token: $AWS_SESSION_TOKEN"
```

The scheme they implement is AWS SigV4 signing.